The marketing team wants Claude in Slack to write in their brand voice. Their manager, Aisha, began pasting the company-wide instructions into her channel's settings, worried that her own text would replace them.

The copying is unnecessary. Claude Tag (Team and Enterprise plans) accepts custom instructions at three scopes, and it concatenates them top-down: first the Slack page, which is the organization-wide root, then the workspace, then the channel. A channel's instructions add to what is set above it, so Aisha writes only the brand-voice guidance.

Channel members in the Claude organization edit a channel's instructions through the `Configure` link in the footer of Claude's replies in Slack. An Owner or a Claude Tag admin can block member edits to that page, and Grid-shared channels have no `Configure` link. A running thread keeps the instructions it began with, so she tests from a new top-level thread.